**How does Spellbook tell whether its AI suggestions are any good for lawyers?**

Spellbook, which builds Claude-powered contract agents for Microsoft Word, tracks acceptance. "For every suggestion we provide, we measure how many actually get accepted by a user," said CEO and co-founder Scott Stevenson. He said the company considers this better than an eval, meaning a formal test of model output, because the acceptance rate measures the subjective preferences of the user and whether Spellbook is meeting them. In other words, the lawyer's decision to keep or reject a suggestion becomes the signal.